Free-tier users of an aquarium-care app get a shorter tool list than paying ones. When a shared code path later tries to switch on `dose_calculator` for a free user of the `claude-sonnet-5-5` bot, the Claude API answers with a 400 error, and `error.details.error_code` reads `tool_reference_unresolved`.

That code comes from mid-conversation tool changes, the Messages API beta turned on by a header such as `inline-tools-2026-09-15`. It means a `tool_addition` or `tool_removal` block named a tool that `tools` does not declare. Here the appended system message contained `{"type": "tool_reference", "name": "dose_calculator"}`, but the free-tier array had no such entry.

When changing tools by reference, declare the complete set in `tools` from the first request and never edit it. Give `dose_calculator` the setting `defer_loading: true` so it remains withheld until a `tool_addition` block offers it.